While tuning prompts for a wilderness first-aid quiz, a developer diffs raw JSON by eye to find the moment Claude Fable 5.2 declined and another model carried on.

The response marks those moments itself. A Claude API Messages request that includes the beta `fallbacks` parameter (header `anthropic-beta: server-side-fallback-2026-07-01`) is re-run on a fallback model after a policy decline. Each switch point appears in `content` as a block of type `fallback`, with one block per model that ran and declined this turn. The block's `from.model` names the model that declined, and `to.model` names the one that continued.

```bash
echo "$response" | jq -r '.content[] | select(.type == "fallback") | "\(.from.model) declined; \(.to.model) continued"'
```

Empty output does not prove that Claude Fable 5.2 answered. Sticky turns, which the fallback model serves without a switch point, contain no `fallback` block; a `fallback_message` entry in `usage.iterations` covers those.